The `processed_at` field on a persisted Claude Managed Agents event is an ISO 8601 value that marks the moment the event finished processing. For an event you sent yourself, the field reads `null` as long as the event is queued behind earlier ones. Three event types are exceptions: `user.define_outcome`, `user.custom_tool_result` and `user.tool_result`. The session processes them on receipt, so their echoes already have `processed_at` populated.